Halfway through a chat, a free user of a running-coach app sometimes upgrades to the paid plan. The coach should then follow new instructions and gain a training-calendar tool. On Claude Sonnet 4.6, the developer handled this by ending the chat and starting a fresh one with a pasted recap.

Claude Sonnet 5.6 offers two mid-conversation capabilities that are new to anyone arriving from Claude Sonnet 5, Sonnet 4.6, Sonnet 4.5, Sonnet 4 or Haiku 4.5. An application can add system messages partway through a conversation, which covers the paid-plan instructions. It can also change tools partway through, a capability that is in beta, which covers the calendar.

Taking a tool away needs care. Dropping it from the request counts as an edit to earlier turns, and Claude Sonnet 5.6 might keep calling it. A `tool_removal` block, also in beta, is the way to remove one.